`client.beta.messages.toolRunner()` doesn't return an `APIPromise`, the promise type that most Anthropic TypeScript SDK methods return, so `.asResponse()` isn't available on it. Its response headers are read through SDK middleware. The `client.messages.stream()` helper lacks `.asResponse()` for the same reason, but the stream it returns has a `.withResponse()` method for reaching the headers.

```typescript
const client = new Anthropic();

const stream = client.messages.stream({
  max_tokens: 1024,
  messages: [{ role: "user", content: "Hello, Claude" }],
  model: "claude-opus-5-6"
});
const result = await stream.withResponse();
```